**I run a small go-to-market team and want concrete examples. What did GitLab's non-engineering teams actually do with Claude?**

Anthropic's GitLab case study describes three such workflows. The sales team used Claude to quickly generate and customize responses to RFPs (requests for proposal), which saved significant time on repetitive tasks. The marketing team turned to Claude to generate content and to translate it efficiently. Technical writers used Claude to rewrite and improve documentation, with the aim of keeping it consistent and clear. These workflows built on broader uses that GitLab team members reported for Claude for Work, such as writing, brainstorming and research.